**Worked example: one check-in with Juno**

Juno is a voice and text health assistant for people with chronic illness. This walkthrough follows a user through a low-energy morning and shows which part of the product does what, based on the Claude customer case study on Juno, which names the Claude models without version numbers.

**Before the conversation.** Juno's agents work from the health data that the user has chosen to share. The user may have uploaded medical history, records, diagnoses and medications, and the app pulls in data from connected devices and wearables where available. Test results and referral letters can come in through a Gmail connection that was newly available when the case study was written.

**The check-in.** The user describes how they feel, mentions that their head hurts, and wonders whether it is the coffee. Claude Sonnet carries this everyday conversation.

**The requests.** Next the user says they have taken their morning medications, and Juno updates the log. They could also ask what they have missed. Because energy is low, they have Juno reshape the calendar around the most important tasks and push the rest to later in the week. These actions draw on roughly 50 tools shared by the voice and text agents, and Claude Opus takes the tool calls where accuracy matters most.

**Underneath.** Claude Haiku reads the transcript and extracts the symptom. A headache is logged with the time and a likely trigger, and the user fills in no form. Severity is scored on Juno's own scale, which is possible because Juno learns each person's baseline way of speaking and infers from their wording how bad the day is.